Deciding where an instruction goes in Claude Code starts with asking how often it applies. A procedure with several steps, or guidance relevant to one area of the code, fits better in a skill or a path-scoped rule. In a big project, topic files under `.claude/rules/` can target specific subdirectories or file types. What remains is needed in every session, such as how to build, how the project is laid out, its conventions and its "always do X" rules, and that is the content for CLAUDE.md.